**Two of our customers each have their own GitHub login. Should I build a separate Claude Managed Agents agent for each one, with that customer's token baked into the MCP settings? (Ruby)**

The token doesn't belong on the agent. Managed Agents splits MCP access between two objects. The agent declares the MCP server's URL in `mcp_servers`, with no authentication. The session supplies the login by attaching vaults, the objects that store credentials, through `vault_ids`:

```ruby
session = client.beta.sessions.create(
  agent: {type: "agent", id: agent.id, version: agent.version},
  environment_id: environment.id,
  async_tools: {type: "enabled"},
  vault_ids: [vault.id]
)
```

Here `client` is an `Anthropic::Client`, and `vault` is the vault you picked for this session. One condition applies: the vaults you attach must contain credentials for the MCP server URLs that the agent declares.